**How to set up a hillclimb before the first edit**

These steps prepare an iterative improvement loop for a Claude-powered app that already has a fixed eval.

1. **Ask for the goal first.** List the metrics and performance fields that the eval actually records, then offer four choices: raise the headline metric (the eval's main quality score), cut cost per request, cut latency, or move to another model and recover the headline metric there. Recommend raising the metric when the eval is new and clearly has room to improve. This question comes first because each goal changes how the loop behaves.

2. **Derive the loop's rules from the answer.** The goal names the primary target for the analyzer, which reads transcripts and proposes changes each round. It also supplies the metric in which the stopping condition is expressed. Finally it sets the guardrails: the remaining recorded metrics are no longer improvement targets, and they must not regress outside noise.

3. **Write the goal into `_state.json`,** the loop's state file. This entry lowers cost while holding accuracy:

   ```json
   "goal": {"target": "cost_usd", "direction": "lower", "hold": ["accuracy"]}
   ```

   With the goal stored, a session that resumes later keeps pursuing it instead of quietly reverting to score climbing.

4. **Select the eval or slice with the most signal per token,** if there is a choice. Look for a score that really depends on the mechanism being tuned, little run-to-run variance at small repetition counts, and a mechanism you can inspect to see why a variant won.